There is no need to resend `status.example.com` when only the HTTP methods of its allow rule in a Claude Tag Bundle are changing. Omitted fields stay as stored, so the hosts survive a request that carries nothing but `match.methods`. Code that saved the rule's `apr_` ID can go on using it, because the ID is the same afterward. This is how the `update` method for domain entries works in the Python SDK for the beta, Enterprise-only Claude Tag API:

```python
client = anthropic.Anthropic()

domain = client.beta.organization.claude_tag.bundles.domains.update(
    "apr_01Tk7mWb4XcQ9dF2yLs8Vn3e",
    bundle_id="capp_011CZkZjLP1cWxj5EtMmdgbq",
    match={"methods": ["GET", "HEAD", "OPTIONS", "POST"]},
)

print(domain.id, domain.match.hosts)
```